**Q: Doesn't the Zoom plugin's Linux SDK skill only document recording bots? I'm after something closer to an AI assistant.**

It covers more than recording. The `meeting-sdk/linux` skill in the Zoom plugin (anthropics/knowledge-work-plugins) keeps production bot architectures in `concepts/high-level-scenarios.md`, and that file holds four scenarios. Scenario 1 is a transcription bot, scenario 2 is a recording bot, scenario 3 is an AI meeting assistant, and scenario 4 is a quality-monitoring bot. The third one is what you are looking for. The skill's suggested path for newcomers puts this scenarios file second, after the `linux.md` quick start and before `meeting-sdk-bot.md` and `references/linux-reference.md`.